To separate a subagent's responses from the main session's in the Python Agent SDK, inspect one field on each `AssistantMessage`. Main-session messages have `None` there. Messages from a subagent that Claude started carry the ID of the tool call that first launched it, so responses can be grouped by that ID. The field in question is `parent_tool_use_id`.

```python
if isinstance(message, AssistantMessage) and message.parent_tool_use_id:
    print("subagent started by", message.parent_tool_use_id)
```